Warehouse staff rarely ask for reports by their formal names. A shift lead types "run the check", while a manager types "the report", and the person designing the agent needs those to yield different results. The `weekly-report` skill in StockPilot, from Anthropic's anthropics/cwc-workshops repository, maps phrasing to four cadences, meaning four kinds of report:

- Daily: "run the check", "the sweep"
- Weekly, on Monday: "the report", "weekly review"
- Monthly: "supplier review"
- Ad hoc: anything else, scoped to what was asked

So the shift lead's wording points to the Daily report and the manager's to the Weekly one. A request that matches none of the phrases is ad hoc. When a request doesn't say which cadence is wanted, the skill tells Claude to infer it from the wording.